**I have an environment key from the Claude Console and a Claude API key on my laptop. Surely those carry over to AWS or Google Cloud?**

Neither does. For self-hosted sandboxes in Claude Managed Agents (beta), an environment key is what authenticates a worker to its queue on the Claude API. Keys generated in the Claude Console don't work on Claude Platform on AWS or on Claude Models on Google Cloud (Anthropic managed). A worker there authenticates with the cloud platform's own credentials: AWS IAM (SigV4) or an API key generated in the AWS Console on AWS, and Google Cloud credentials on Google Cloud.

Your laptop changes too. Calls from your own machine, such as creating sessions and reading queue stats, use the platform's credentials in place of a Claude API key.